# Decision guide: can this plugin version be served after its content scan?

Content scanning is a claude.ai organization setting that checks newly stored plugin versions, with some exempted by claude.ai. Organizations that use customer-managed encryption keys or zero data retention are not offered it. In the Plugins API for Claude Enterprise, the result appears in `content_scan`.

**Start by reading the right object.** The plugin object carries the scan of its served version only, the version members receive. For a candidate, including a version that is waiting on its scan, fetch the version:

```http
GET /v1/organizations/plugins/{plugin_id}/versions/{version}
```

**Then decide from its `content_scan`.** While scanning is on, these rules determine whether members can get the plugin when that version is served, and what a request to switch to it returns.

- **Is it `null`?** The version was never scanned, perhaps because it was stored before scanning was enabled. The scan withholds nothing, and you can serve it.
- **Is `status` `completed` with `assessment` `pass` or `warn`?** Serve it; the scan does not withhold it.
- **Is `status` `processing`?** Hold off. The plugin is withheld while this version is served, and the switch returns `409 scan_pending`.
- **Is it `completed` with `fail` or `unknown`?** It is withheld, and the switch returns `400 scan_failed`.
- **Is it `errored` with any `reason` except `scan_unavailable`?** The outcome is the same: withheld, with `400 scan_failed`.
- **Is it `errored` with `scan_unavailable`?** You cannot tell from the response whether members are blocked. A request to serve the version looks at the scan again and answers according to what it finds. A result that remains unavailable gives `503`, and a scan that could not run gives `400 scan_failed`.

An acceptable scan is not enough by itself, because installation settings must also make the plugin available to the member.